**Intake form guide: five things to ask a team that requests async tools**

Our platform group reviews requests to enable async tools in Claude Managed Agents, the setting that lets an agent keep going while tool calls run. Reviewers ask the following.

**Where does the workload run, and on what model?** Decline if the answer is Amazon Bedrock, a self-hosted Claude Managed Agents server, or a model without support for async tools. If the team writes only "self-hosted", ask whether they mean the server or a self-hosted sandbox, since these are different.

**What should happen while a person considers an approval?** If everything has to stop, decline. Under async tools an approval holds its own tool call and nothing more, and the agent stays active.

**Does the agent use subagents or workflow runs?** The session's `async_tools` value reaches their threads as well as the primary thread, and their waiting calls appear on the session stream as they come. The team's client must be ready for them. An advisor's thread and an outcome evaluation's thread are unaffected by the setting.

**Has the team used async tools on the Messages API?** That experience can mislead them. There, developer code tells the model that a call is still in progress and supplies the result afterward. In Claude Managed Agents the server does that job, and no call gets more than one result.

**Is this a scheduled deployment?** If so, `async_tools` can be given on create or changed on update. Every run's session copies the deployment's value, so the team should expect a change to begin with the next run. Warn them that model support is checked at the moment they enable the feature, and once more if they swap the agent while it is enabled.